**`error_during_execution` after a crash**

`error_during_execution` is a result subtype that a Claude Agent SDK call can end with when the underlying Claude Code process crashes. After such a crash, the result may carry zeroed `usage`, `total_cost_usd`, and `modelUsage`, so its numbers can't be relied on as the call's spend. A crash can also end the call with no final result at all. In both cases, the application has to recover what it can from the messages that arrived before the crash.